After years on a Mac, backend developer Marcus is issued a Windows workstation. He types the Claude Code install command he remembers, the `curl -fsSL ... | bash` form, into Windows PowerShell. The reply is `A parameter cannot be found that matches parameter name 'fsSL'`, which puzzles him because those flags have always worked.

The command he typed is the macOS/Linux installer. In Windows PowerShell, the name `curl` is an alias (a substitute name) for `Invoke-WebRequest`, and `Invoke-WebRequest` rejects the `-fsSL` flags. The fix is to drop the macOS/Linux line and run the Claude Code installer written for PowerShell:

```powershell
irm https://claude.ai/install.ps1 | iex
```

To check that it installed, Marcus opens a new terminal and runs `claude --version`.